`agent.custom_tool_use` and `user.custom_tool_result` are the pair of events that bracket a call to a wrapped MCP tool in Claude Managed Agents (beta). A wrapped tool is a Model Context Protocol server tool declared on the agent as a custom tool. The agent emits the first event. The worker in your self-hosted sandbox, if the call is allowed, relays it to the server over the MCP session it already holds open. Whatever the server responds with goes back in the second event.